**Can I add a plugin to a Claude Tag Bundle by its name? I tried and got a 400.**

An added plugin entry must be a plugin ID, and anything else is invalid. The Claude Tag API (beta, Claude Enterprise organizations only) returns `400` with no error code for that mistake and for these other Bundle request errors:

- An unknown field in a plugins request
- A repository entry that matches none of the accepted repository entry forms

Invalid input isn't the only trigger. A `400` without a code also appears when the operation doesn't apply to the channel, workspace, Bundle or organization in question. Read the error message, since it names what to correct.